An admin at a company that makes restaurant inventory software likes to learn new tools by clicking through them and fixing mistakes afterward. Her company has just been approved for an Anthropic program, and she plans to try a few answers to see what each one does.

That habit is risky in the setup of Enterprise Frontier Safeguards (EFS), which is in beta. On Claude Platform, a customer can't reverse some choices on their own. These include linking a Claude organization to the company, selecting **Customer use** for an organization, and accepting the EFS terms.

She should settle the plan before opening the setup flow in the Verification Portal, Anthropic's site for applying to programs. That means knowing which organizations to link, how each one is really used, and whether the company wants the terms. Before accepting, she should also read up on what getting access changes for linked organizations.